`user.tool_confirmation` and `user.custom_tool_result` are the events with which a Claude Managed Agents client resolves pending tool calls. The first answers a call whose `evaluated_permission` is `ask`, and the second answers a custom tool's call. If the SSE stream drops while an `agent.tool_use`, `agent.mcp_tool_use` or `agent.custom_tool_use` still awaits one of them, the session deadlocks. The stream has no replay, so the client disconnects, the session idles, the client reconnects, and no resolution is sent. Fetching `GET /v1/sessions/{id}/events` on each connect and deduping by event ID avoids this.